Imagine a Claude API response with status 409, which the Anthropic C# SDK would ordinarily retry, arriving with a header that says `false`. The SDK follows the header, not the status, and doesn't retry. That header is `x-should-retry`, and its other possible value is `true`. Timing is handled separately: the SDK waits between attempts for the period given in the `retry-after` header, or falls back on a short exponential backoff.